An on-call developer is debugging an agent late at night. He has a store ID and a version ID from an alert and wants to read that one past change from a terminal, without writing a script.

A single curl call to the Claude API's beta Retrieve a Memory Version endpoint does it. A memory version is one entry in a memory's history. He sets `MEMORY_STORE_ID` to the `memstore_...` value, `MEMORY_VERSION_ID` to the `memver_...` value and `ANTHROPIC_API_KEY` to his key, then runs:

```bash
curl https://api.anthropic.com/v1/memory_stores/$MEMORY_STORE_ID/memory_versions/$MEMORY_VERSION_ID \
    -H 'anthropic-version: 2026-10-21' \
    -H 'anthropic-beta: agent-memory-2026-07-22' \
    -H "Authorization: Bearer $ANTHROPIC_API_KEY"
```

The key travels as a bearer token in the `Authorization` header. Retrieve operations default to the `full` view, so he adds no query parameter.